**Plain words, an exact request, the task up front**

Three habits make a request to Claude easy to follow. The wording is simple enough for any reader, the writer says precisely what is wanted instead of circling around it, and a plain statement of Claude's task comes first. The Claude Academy course "Claude with Amazon Bedrock" groups these habits under the principle of being "clear", which it pairs with a second principle, being "direct".